**I use Claude for some prototypes, but a lot of my work ends up as Vercel previews or in v0. I assume dot. isn't limited to Claude artifacts. Correct?**

Correct, going by its listing in the Claude marketplace. dot. is a plugin that creates review links on which people leave pinned comments, and the listing says it "Works with Claude artifacts, Vercel previews, Lovable, v0, or any URL." Both of the places you mention are named explicitly, along with Lovable and artifacts built in Claude. The final item, any URL, extends the claim beyond those four named cases, so a page made with some other tool also falls within what dot. says it supports.